**Q: Where are Claude Code's sign-in restrictions actually checked? Could an engineer launch it differently and skip our Enterprise Admin Console policy?**

They could. The sign-in keys, such as `forceLoginOrgUUID` and `enforceAnthropicSignIn`, are checked on the developer's computer. A developer who changes how Claude Code starts on their own machine can run sessions on the Anthropic API under another login, and your Enterprise Admin Console settings don't apply to those sessions. If your developers don't need direct access to the Anthropic API, set `allowedProviders` in the computer's managed settings and leave `"anthropic"` out of it, which limits this bypass. If they do need direct Anthropic API access, that option doesn't fit, and only controls outside Claude Code limit the bypass.